Anthropic's Python async tool loop tutorial for the Claude Messages API uses a stand-in slow tool that sleeps for 10 seconds and returns a fixed summary. A real replacement, such as a test runner that launches child processes, needs more care. Check that the cleanup at the end of the loop can still halt it, children included. Each background call also has to come to an end, and the way to ensure that is a time limit on the slow work.